# Worked example: `Host unreachable` in Claude Desktop on Windows

Priya starts an SSH session in Claude Desktop on her Windows laptop and sees `Host unreachable`. This message says that her computer couldn't open an SSH connection to the remote machine. `Host did not respond`, `Host name not found`, `Connection refused`, `Connection timed out`, `Network error`, `SSH handshake failed` and `Host closed the connection` say the same thing.

Her first question is whether this is a timeout or jump host failure. It would be if the machine took more than 30 seconds to respond, or if she reached it through a jump host or a `ProxyCommand`. Neither applies, so a terminal test comes next.

She selects **View details** on the error card to read the full error. (**Technical details**, under the **Test connection** button, is the other place to read it.) The details include an `ssh` command, so she runs that one and doesn't need to build her own from the connection's settings.

She normally works in Git Bash, but she opens PowerShell, because Desktop uses neither the `ssh` in Git Bash nor the one in WSL. PowerShell can't find `ssh`. The step for that result is to install Microsoft's OpenSSH client, which she does before running the command again.

This time `ssh` runs and fails, so she sends the output to her network administrator. The remote machine's administrator is the other suitable recipient. A successful connection would have led her to check for an SSH setup that works in a terminal but not in Desktop. A question or warning about the host key would have required checking that key before answering.